The `skills` and `multiagent` fields extend an agent in Claude Managed Agents. The `skills` array takes Anthropic skills, whose `skill_id` is `xlsx`, `docx`, `pptx` or `pdf`, and custom skills, which also carry a `version` such as `"latest"`. The `multiagent` field makes the agent a coordinator of the agents it lists.

```jsonc
"skills": [{"type": "anthropic", "skill_id": "xlsx"},
           {"type": "custom", "skill_id": "skill_abc123", "version": "latest"}]
"multiagent": {"type": "coordinator", "agents": [{"type": "agent", "id": "agent_..."}]}
```